**Does the failure hit one model or all of them?**

The scope of a breakage hints at its cause. When a Claude API request field is refused only by a newly adopted model, the model may be rejecting it. When the field fails across every model after a team moves to a newer API version, that version may have removed it. These are the two routes by which a deprecated request parameter stops working, so both model upgrades and API version upgrades call for a check of the parameters sent.